**Q: I'm new to the admin side of the Claude API. What can I actually do with the people inside an RBAC Group?**

The Claude API's beta organization endpoints give you three operations on the members of an RBAC Group. You can list the members that a group has, add a User to a group, and remove a User from a group:

```
GET    /v1/organizations/rbac_groups/{rbac_group_id}/members
POST   /v1/organizations/rbac_groups/{rbac_group_id}/members
DELETE /v1/organizations/rbac_groups/{rbac_group_id}/members/{user_id}
```

Each path identifies the group through `{rbac_group_id}`, and the removal path also identifies the User through `{user_id}`. One limit applies to the add and remove operations: when an identity provider has provisioned a group, which gives it the source type `"scim"`, its membership cannot be modified via the API.